**Retiring a home-made difficulty scorer**

For a public library's patron assistant, a developer wrote a keyword scorer that guesses how hard each question is and picks a reasoning allowance to match. It misjudges often: "renew my card" gets the slow path, while a tangled interlibrary loan question gets rushed.

Adaptive thinking on the Claude API makes the scorer unnecessary. The developer sends `thinking={"type": "adaptive"}` to a supported model such as `claude-opus-5-6` and sets no token budget at all. For every request, Claude itself determines whether to think and for how long. The card renewal stays fast, and the loan question receives the reasoning that it needs.

This design fits traffic where easy and hard requests arrive mixed together. It also fits agent work, where one step may need careful reasoning and the next may need none.